**Q: Need a fresh connect token for our Claude Enterprise MCP tunnel. Who makes it, and where?**

An Owner creates it, meaning someone with the Owner or Primary Owner role. If that isn't you, ask one of them. In claude.ai, the Owner goes to **Organization settings > Tunnels** (https://claude.ai/admin-settings/tunnels), opens the tunnel's page, and creates the token under **Connect tokens**.

Every connect token needs its own name, so have the Owner add the date to the new one's name. The connect token is what the tunnel client in your stack reads at startup. If the page has no **Connect tokens** section, the tunnel is from the research preview, and "Upgrading from research preview" comes first.